**One directory per skill**

To add a new specialized capability to a Claude Agent SDK session, make a directory for it on disk and put a single definition file inside. Every skill gets a separate directory, so two skills do not share one. The file inside is called `SKILL.md`, and the resulting path follows a pattern such as `.claude/skills/<name>/SKILL.md`. An Agent Skill in the SDK is defined by this file on the filesystem.